An OpenTelemetry Collector whose hostname resolves only to a non-public IP address is a likely source of failed span deliveries from the Claude API, and so is a hostname that doesn't exist at all. The Console labels both cases "Invalid address". When the lookup itself breaks, as happens if the hostname's DNS server returns an error, the label on the destination's failed delivery is "Temporary DNS failure".